To have Claude filter search results with code before they reach the context window, a Claude API request declares the February 2026 web search and web fetch tools in its `tools` array. Anthropic demonstrated this with the model `claude-opus-4-6`. Each entry has a `type` and a `name`:

```json
"tools": [
  {
    "type": "web_search_20260209",
    "name": "web_search"
  },
  {
    "type": "web_fetch_20260209",
    "name": "web_fetch"
  }
]
```

These two types, `web_search_20260209` and `web_fetch_20260209`, are the versions that carry dynamic filtering.